Two services at a catering company, a PHP menu builder and a Ruby allergen labeler, create Claude clients without arguments on a host with several credentials configured. Their developer wants to predict which credential each picks.

For API version `2026-10-21`, the Anthropic PHP and Ruby SDKs take the first match:

1. `ANTHROPIC_API_KEY`
2. `ANTHROPIC_AUTH_TOKEN`
3. `ANTHROPIC_PROFILE`, which names a profile
4. the workload identity federation variables
5. the active profile on disk

PHP's order is new: earlier versions tried the active profile before the federation variables, so a host with both can switch credentials on upgrade. Ruby's order is unchanged, but an empty `ANTHROPIC_API_KEY` or `ANTHROPIC_AUTH_TOKEN` now counts as unset. An empty `ANTHROPIC_API_KEY` used to hide the token and everything after it. Passing one credential explicitly bypasses the list.